A graduate student wrote a Windows meeting client for his research lab using the Zoom Windows Meeting SDK. It runs on his own laptop, where he builds it, but fails on the lab's shared computer.

This symptom appears in the deployment guide of the Zoom plugin, found in Anthropic's knowledge-work-plugins GitHub repository and based on SDK v6.7.2.26830. When an app works on the development machine but not on the target, the target machine is missing the VC++ redistributable, Microsoft's installable package of Visual C++ runtime libraries.

He has two ways to fix it. One is to bundle the runtime DLLs with the app. The other is to require that the VC++ 2019 Redistributable be installed on the target machine. The guide's deployment checklist also says to test on a clean machine without Visual Studio installed.